The Smartling MCP server in the Claude plugin marketplace works with the strings in a user's Smartling projects. Its listing says users can search, tag and review strings across those projects. The server also handles string issues and quality questions that pass between reviewers and linguists, which a user can raise, track and resolve from the AI assistant.